An IT administrator named Farah automates which plugins her organization installs, using a TypeScript script written against the beta. After she upgrades the SDK, the call that writes an installation setting is no longer found, and she notices that her requests lack a header they used to carry.

Version 1.21.0 of the Anthropic TypeScript SDK, released on 2026-12-14, added support for plugins and plugin marketplaces outside beta, and it adjusted the beta side too. The beta plugins methods stopped sending the `ce-plugins-2026-09-01` beta header, which the API no longer needs, so the missing header is expected and Farah has nothing to restore. The beta method that writes a plugin's installation setting was renamed from `set` to `update`, the name it has outside beta. She changes that call to `update`, and she can also move the script to the non-beta plugins support.